After one Claude model declines a request and a second model answers it, another attempt on the first model in that conversation is likely to be declined again. A developer can skip that attempt by routing subsequent turns to the model that gave the answer, accepting that the original model no longer handles them. This spend-control technique on Claude Platform is called staying on the fallback model.